**When to involve the network team: reading `doctor` output for an MCP tunnel**

A tunnel client that never connects may look like a firewall problem, yet only some results point to the network. Before filing a ticket, the operator of a Claude Enterprise MCP tunnel on Docker Compose should run the tunnel client's diagnostic command, `doctor`, from the install's deployment directory:

```bash
docker compose exec tunnel-client /tunnel-client doctor --config /etc/tunnel-client/config.yaml
```

If the container isn't running, skip this command. Read `docker compose logs tunnel-client` and look up its message among the tunnel client errors.

**File the ticket when DNS or TCP fails.** Ask for the firewall rules to be compared with the outbound connections that the tunnel stack makes.

**Ask one question when TLS fails:** does a forward proxy intercept TLS on the outbound path? If one does, apply the fix for the error `certificate signed by unknown authority`. If none does, the firewall is the thing to check.

**Keep the problem yourself when an error message appears** in the output or in the tunnel client's log, and match it against the tunnel client errors.

**Look at limits when every check passes.** Two conditions leave `doctor` reporting success while the client stays unconnected: the tunnel is at capacity, or the log shows `exceeds limit 100`. For capacity, search the tunnel client's log for `relay reports this tunnel at capacity`, reading it without `--since`, because the line appears only in about the first minute of the wait.

For a research preview tunnel (one whose claude.ai page shows a **Beta** badge or **Beta token**, or has no **Connect tokens** section), this guide holds only on release 3.0.0 or later.